# Timeline: Claude Code 2.1.345 changes that reach back to earlier versions

Several entries in the Claude Code 2.1.345 changelog describe a change that began earlier or a behavior that returned. They are arranged here by version.

**Since 2.1.283: invalid managed sandbox values count.** Managed `sandbox` settings that hold an invalid value are no longer ignored. They can restrict commands or stop Claude Code from starting. The change is breaking and has applied since 2.1.283, and the 2.1.345 notes record it. Running `claude doctor` lists most such values.

**Before 2.1.341: two cleanup keys under `Settings` were ignored.** In macOS managed preferences profiles, `cleanupPeriodDays` and `desktopSessionCleanupPeriodDays` were ignored when they were placed under `Settings`.

**2.1.345: those keys are ignored again.** The release returns to the behavior from before 2.1.341. Administrators have to set both keys outside `Settings`.

**2.1.345: remembered go-aheads work again.** With auto memory, a user can ask Claude to remember a standing permission such as "always push after you commit". Claude can once more act on it without asking each time.

**2.1.345: recently allowed apps are usable again.** For computer use on macOS, typing a new prompt again lets Claude use the apps that the user allowed in the last 24 hours.

The entries for auto memory and computer use say "again" without naming the version in which the earlier behavior stopped.